**When an admin must act before the 5.6 models work**

An administrator had to step in before Opus 5.6 and Sonnet 5.6 could be used in two settings as of Claude Code 2.1.354. Through the Claude apps gateway, both models are refused until the admin adds them under `models`, since `auto_include_builtin_models` doesn't include them; the gateway remained on 5.5. On Enterprise plans, both started switched off. After an admin enables them there, saved 5.5 picks and the names `opus` and `sonnet` resolve to the 5.6 models, but the Enterprise default was kept at Opus 5.5 "for now".